**Q: How long does Anthropic hold Batch API data submitted from an EFS workspace? I expected zero days.**

Up to 29 days. Batches aren't eligible for Zero Data Retention (ZDR), even in a workspace that uses Enterprise Frontier Safeguards (EFS, in beta). Anthropic stores the prompts and responses of a batch outside your bucket for that period.

Availability is limited as well: some organizations can't use Claude's Batch API in an EFS workspace at all. Whether batches are unavailable to you or simply unsuitable because of the retention, the alternative is the same. Send each request on its own through the Messages API, which EFS covers.